**Q: `/auto-mode-setup` draft has one wrong line. Can I accept everything else and skip it?**

Not during the review. Claude Code's `/auto-mode-setup` command scans in the background and then shows you a draft of `autoMode.environment` entries, the prose descriptions that tell the auto mode classifier which repos, buckets, and domains are trusted. You accept or discard that draft as a whole.

If most of the draft is right, accept it. Claude Code writes it to `~/.claude/settings.json`, and you can open that file afterwards to correct or remove the single entry you disagree with. Once you've saved the edit, `claude auto-mode config` shows the result.